**`$.clock.every` and `$.clock.after`: timer lifetime**

`$.clock.every` and `$.clock.after` are the Claude Code mods API replacements for `setInterval` and `setTimeout`, taking the delay in milliseconds first. A mod uses them for background work that outlives a single event, starting them from a `session.start` hook. These timers don't survive a reload: they stop after the mod's module reloads. The JavaScript timer below fires every 60,000 milliseconds and stops after such a reload.

```javascript
on('session.start', async ($, e, next) => {
  $.clock.every(60_000, () => $.ui.status('still watching'))
  return next(e)
})
```